A swim club times its meets with a device that exports CSV files, and a parent who codes in Java wants an agent to turn them into rankings. Everything needed is in the uploaded files, so browsing and searching have no part in the job.

The agent toolset of Claude Managed Agents (beta) can be configured for this in the Anthropic Java SDK. `.defaultConfig(...)` sets the auto permission policy as the default, and two `.addConfig(...)` calls disable the `web_fetch` and `web_search` tools. The finished toolset goes to `.addTool(...)` on `AgentCreateParams.builder()`.

```java
.addTool(BetaManagedAgentsAgentToolset20260401Params.builder()
    .defaultConfig(BetaManagedAgentsAgentToolsetDefaultConfigParams.builder()
        .permissionPolicy(BetaManagedAgentsAutoPolicy.builder().build())
        .build())
    .addConfig(BetaManagedAgentsWebFetchToolConfigParams.builder().enabled(false).build())
    .addConfig(BetaManagedAgentsWebSearchToolConfigParams.builder().enabled(false).build())
    .build())
```

Each web tool has its own config class, so turning off web access takes both lines. `enabled` should be true on either tool only when the job as described needs the web.